Engineers at a drone-mapping company mention Claude in their flight-software Slack channel and paste in code by hand, since Claude has no access to their tools there. The platform developer wants to grant that access from a script, and later extend it to everyone in the workspace.

A Claude Tag Bundle does this job. It is a named set of access to an organization's tools, used by Claude Tag, which is Claude working as a teammate in Slack. The Claude Tag API attaches a Bundle at one of two places: a Slack channel or a Slack workspace.

The developer attaches the Bundle to the flight-software channel for the trial, then to the workspace for the wider rollout. The API is in beta, is limited to Claude Enterprise organizations, and needs the `write:claude_tag` scope on the key to make changes.